On a new MacBook, Kwame wants to speak to the Claude Code CLI at home and switch that off in the shared office. One command, `/voice`, controls voice dictation, with an optional mode argument:

| Command | Effect |
| :- | :- |
| `/voice` | Toggles on or off, keeping the current mode |
| `/voice hold` | Enables hold mode (record while a key is held) |
| `/voice tap` | Enables tap mode (tap to start, tap again to send) |
| `/voice off` | Disables dictation |

Enabling dictation runs a microphone check. On macOS, the check triggers the system microphone permission prompt for the terminal if that permission has never been granted, so Kwame should expect the prompt on this fresh machine. At the office he runs `/voice off`, and at home `/voice` turns dictation on again. He must be authenticated with a Claude.ai account.